**Making an installed Claude Cowork plugin reflect a team's context**

To make a plugin match how a team really works, a Claude Cowork user gives Claude material to build from: uploaded examples, shared context or pointers to particular assets. Claude updates the existing plugin in place during a new Cowork task that the two carry out together. After installation, that task is started by going to Customize → Plugins → [Plugin name] and clicking Customize.